**Updating `stop-hook-nudge.sh`**

`stop-hook-nudge.sh`, the Stop hook that prompts Claude to commit and push in Claude Code self-hosted environments (public beta on Team and Enterprise plans), exists in earlier and current versions. Search your copy for this text:

```text
checked out in the project directory
```

If it's missing, the copy is an earlier one. Replace it now with the current script everywhere you installed it, then restart the runners. Leave your Stop hook settings as they are, except to raise `timeout` on a large checkout. Once replaced, the script no longer prompts about uncommitted files in a submodule.